Mei-Ling maintains the CI pipeline for a mobile banking web app and plans a long debugging session on flaky tests. She names the project in plain words at the start and would rather not repeat an identifier with every question.

The testdino-health skill, which belongs to the TestDino plugin in the anthropics/claude-plugins-community GitHub repository, has guidance for this. After calling TestDino's `health` tool, which confirms organization access and project access among other things, Claude is told to extract the correct organization and project from the response. The skill then says: "Reuse the chosen `projectId` for the rest of the conversation." The `projectId` is the value that identifies a TestDino project in follow-up prompts.

In Mei-Ling's session, that means the project is picked out of the `health` response once, and the same `projectId` is meant to carry through her later questions in that conversation.